# Programmatic access compared with manual credentials for MCP tunnels

A tunnel stack is the pair of components, cloudflared and Anthropic's proxy, that runs in your network as part of an MCP tunnel on Claude Platform (research preview). The stack must authenticate to the Tunnels API, and there are two ways to arrange that.

| | Programmatic access (recommended) | Manual |
| --- | --- | --- |
| Basis | Workload Identity Federation, set up when you create the tunnel | Static credentials that you supply |
| API tokens | Short-lived, minted by the stack from your identity provider | Not minted by the stack from an identity provider |
| Tunnel token | Fetched by the stack | Taken from the Claude Console by you |
| Certificates | The stack generates and registers a CA certificate automatically | You register a CA in the Console and supply a server certificate that it signed |
| What you need first | Permission to manage federation rules, a registered OIDC issuer, and a federation rule with the `workspace:manage_tunnels` scope | The token and the certificate above |

The certificate row matters under both methods. Anthropic will not connect to a tunnel that has no registered CA certificate. That rule guarantees that payloads are encrypted whenever they cross Cloudflare's network, which provides the transport. The proxy terminates the inner TLS session with a certificate held only by you, which leaves Cloudflare unable to read requests or responses, although it still receives connection metadata.

The tunnel itself has three possible origins: you can create it in the Claude Console, create it through the API, or let the Helm chart's setup hook create it during install.